**Request body of `POST /v1/organizations/spend_limits` (Claude Enterprise Admin API)**

The body of this call, which sets a per-user spend limit, has three fields:

- `scope` (required): `{ "type": "user", "user_id": "user_..." }`
- `amount` (required): the new limit for the period
- `period` (optional): defaults to `"monthly"`

A `period` other than `"monthly"` returns 400 "period: not yet supported". A badly formed user ID returns 400 "scope.user_id: malformed", while an ID for someone outside the organization returns 400 "scope.user_id: not a member of this organization". The API is in public beta for Enterprise plans with usage credits enabled.